A museum-ticketing vendor's offboarding script deletes a departing admin's Claude account. Its developer assumes that the admin's details vanish from past security sign-off records as well, and writes that in a code comment.

The comment is wrong. A sign-off is an attestation on the Security posture page in claude.ai, and when a person causes an attestation activity, the Compliance API's Activity Feed records four things about them: user ID, email address at that time, and the request's IP address and user agent. Leaving the organization doesn't hide these values, and deleting the account doesn't either. Every key that covers the organization and holds `read:compliance_activities` or `read:org_audit` can go on reading them.

All four are personal data. If the vendor collects them, its copies outlast the person's membership, and the people who attest should be told beforehand.